Dmitri's tutoring app stores each conversation and tidies it before resending: whitespace is trimmed and blocks get sorted by type. Since adding that cleanup, follow-up requests fail with a 400 error whenever Claude's earlier reasoning is part of the history.

The cause is how the Claude Messages API treats thinking blocks sent back in a request. Such a block has `type: "thinking"`, the `thinking` text as returned by the API, and a `signature` copied exactly from the previous response. The signature is used to verify that Claude generated the block.

```json
{"type": "thinking", "thinking": "<text as returned>", "signature": "<signature as returned>"}
```

Thinking blocks must be passed back unmodified and in their original order, and a modified block results in a 400 `invalid_request_error`. Dmitri's fix is to exclude these blocks from trimming and sorting, storing and replaying them exactly as received.